At a logistics firm, cloud administrator Daniel gets a complaint: the invoice agent reads no files and runs no commands. A teammate recently pointed it at a storage bucket. The agent is a Claude Managed Agents session on Amazon Bedrock (beta API), so Daniel calls `GET /anthropic/v1/sessions/{session_id}/events` and finds a `session.error` event with the error type `s3_access_denied_error`.

That type has two possible causes. Either S3 refused the execution role of the sandbox, where the session's tools run, or the bucket belongs to an account other than the one that created the session. Until the sandbox starts successfully, no tool runs in it, which explains the silence.

The error's `path` field gives the `mount_path` of the failing entry, so Daniel knows which bucket to check. When the entry could not be identified, `path` is null.